Grouping model IDs by version is a quick way to check whether an agent's tool calls can be gated on a model outside the 4-series. Ending in `5-6`: `claude-opus-5-6` and `claude-sonnet-5-6`. Ending in `5-5`: `claude-opus-5-5`, `claude-sonnet-5-5`, and `claude-haiku-5-5`. Ending in `5-2` or `5-1`: `claude-fable-5-2`, `claude-mythos-5-2`, `claude-fable-5-1`, and `claude-mythos-5-1`. Plain `5`: `claude-opus-5`, `claude-sonnet-5`, `claude-fable-5`, and `claude-mythos-5`. Add `claude-mythos-preview`, and all fourteen, alongside the supported 4-series models, work with permission policies in the Claude Managed Agents beta.